**Where the proxy address goes in a Node.js car-wash scheduler**

The owner of a car-wash chain wants his booking assistant's outgoing calls to pass through a relay listening on port 8888. His developer, using the Anthropic TypeScript SDK on Node.js 22 with `claude-opus-5-6`, is looking for the place to put that address.

Proxy behavior in this SDK is changed with custom `fetchOptions`, an object of settings added to requests, and the proxy setting inside it is specific to each runtime. For Node.js the key is `dispatcher`, and its value is a `ProxyAgent` from the `undici` package, constructed with the proxy URL:

```typescript
import * as undici from "undici";

const client = new Anthropic({
  fetchOptions: {
    dispatcher: new undici.ProxyAgent("http://localhost:8888")
  }
});
```

Install the package with `npm install undici@7`. The version matters here: on Node.js 22 and 24, `ProxyAgent` from `undici` 8 doesn't work with the built-in `fetch` that the SDK relies on.